A dental-supply distributor runs its order-entry helper on Microsoft Foundry and wants a second copy on Google Cloud for a new regional office. The developer starts building a lookup table, expecting a different model name for every cloud.

For Claude Opus 4.8, most rows of that table would be identical. The plain ID `claude-opus-4-8` is the one to pass on five of the model's seven platforms:

- Claude API
- Microsoft Foundry
- Claude Platform on AWS
- Claude Models on Google Cloud (Google managed)
- Claude Models on Google Cloud (Anthropic managed)

Both Google Cloud options share the same string, so the new office's deployment reuses the Foundry value unchanged. The two exceptions are the Amazon Bedrock entries: `anthropic.claude-opus-4-8` on Amazon Bedrock and `global.anthropic.claude-opus-4-8` on Amazon Bedrock (bedrock-runtime). The lookup table needs overrides only for those two.